Writing a log parser for a law firm's research assistant, Devon wants a complete list of the file operations the memory feature defines, so that no case slips through his switch statement.

In the beta Messages API of the Claude Platform, these operations form `BetaMemoryTool20250818Command`, a union of six memory tool commands. Each carries a `command` field, the command type identifier, and its value tells them apart:

- `"view"` (`BetaMemoryTool20250818ViewCommand`)
- `"create"` (`BetaMemoryTool20250818CreateCommand`)
- `"str_replace"` (`BetaMemoryTool20250818StrReplaceCommand`)
- `"insert"` (`BetaMemoryTool20250818InsertCommand`)
- `"delete"` (`BetaMemoryTool20250818DeleteCommand`)
- `"rename"` (`BetaMemoryTool20250818RenameCommand`)

Because every member of the union has a fixed `command` value, Devon can branch on that one field. Six cases cover the whole union, and each case then reads the fields that belong to that command.